`VertexBackend` and `GoogleCloudBackend` both connect the Anthropic Java SDK to Google Cloud, but they serve different offerings. `VertexBackend` ships in `com.anthropic:anthropic-java-vertex` and is for Claude Models on Google Cloud (Google managed). `GoogleCloudBackend` ships in `com.anthropic:anthropic-java-google-cloud`, is for Claude Models on Google Cloud (Anthropic managed), and is in beta. Each is a `Backend`, the platform-specific implementation that is passed to the client builder.

```java
// Google managed
AnthropicClient googleManaged = AnthropicOkHttpClient.builder()
    .backend(VertexBackend.fromEnv())
    .build();

// Anthropic managed (beta)
AnthropicClient anthropicManaged = AnthropicOkHttpClient.builder()
    .backend(GoogleCloudBackend.fromEnv())
    .build();
```